**Decision guide: custom skill, Anthropic skill, or both?**

Skills reach Claude through the `container` parameter of a Messages request on the Claude API, made in the Python SDK with `client.beta.messages.create`. The `container.skills` list names each skill by type, ID and version. The Claude Cookbook tutorial "Building custom Skills for Claude" (October 15, 2025) shows both types and how to mix them.

**The task depends on your own methods.** Upload a custom skill and reference it with `"type": "custom"` and the skill ID that the upload returned. The tutorial's Financial Ratio Calculator is this kind of skill. Given CSV, JSON or text data, it works out ROE, P/E, Current Ratio and other key ratios, reads them against industry context, and generates formatted reports on a company's financial health.

**The task is a standard document format.** Use an Anthropic pre-built skill, referenced with `"type": "anthropic"` and a short ID, such as `"pptx"` for PowerPoint.

**The task needs a document built to your standards.** Put both entries in the same list. Either type can request `"version": "latest"`.

```python
container={
    "skills": [
        {"type": "custom", "skill_id": brand_skill_id, "version": "latest"},
        {"type": "anthropic", "skill_id": "pptx", "version": "latest"},
    ]
}
```

Here `brand_skill_id` is the ID of an uploaded brand guidelines skill. The tutorial uses this pairing for a branded deck. Its prompt spells out a title slide for "Q4 2025 Results", a revenue overview with a Q1-Q4 growth chart, and a slide with three key achievements. It then instructs Claude to apply all brand colors, fonts and formatting standards.

| Need | `type` | `skill_id` |
|---|---|---|
| Your uploaded expertise | `"custom"` | ID returned at upload |
| Pre-built PowerPoint support | `"anthropic"` | `"pptx"` |